Direct access to Claude Mythos 5.1 is not needed to get "Mythos-quality vulnerability findings," according to Anthropic, which describes that model as its most cyber-capable. All Enterprise customers can have their codebase scanned by it through a product that is in public beta for Claude Enterprise. The product that runs these scans is Claude Security.